# Code Review: New Claude Prompt for Sorting Support Tickets

**Change under review.** The pull request adds this prompt to an application built on Claude:

```text
Read the customer ticket below and label it as billing, technical, or other.
```

**Author's note.** "I tried three tickets and each label looked right."

**Reviewer's comments.**

The wording is a reasonable start, and my concern is the testing. All three tickets are tidy, single-topic messages, the kind of input that seems obvious to us as the builders. Most engineers fall into this trap: we test once or a few times with cases we expect, while real customers use the feature in ways we did not anticipate.

Since this is a serious application, I am requesting systematic evaluation before merge. Please run the prompt through an evaluation pipeline, which is automated testing that scores a prompt. It should let us do three things:

- Test the prompt against expected answers, here the correct label for each ticket.
- Compare different versions of this same prompt when the wording changes.
- Review the outputs for errors.

**Author's reply.** "That takes longer than my spot checks."

**Reviewer.** It does. Scoring a prompt in a pipeline and iterating on objective data means more work and more cost upfront. What we get back is much more confidence that the prompt is reliable. Objective scores over a wide range of scenarios will let us revise without guessing and find problems before customers do.

**Status.** Changes requested.